Web-based connectors and desktop connectors are the two connector architectures that Claude supports. A connector links Claude to an external tool or data source. The web-based kind uses Remote MCP, where MCP is the Model Context Protocol open standard, and the desktop kind is the other option. Claude Enterprise administrators planning integrations compare these two architectures when deciding which to use for a tool.